A touring theater company forwards chat messages from venue staff to its logistics agent, each one dropped in as a fresh `user` message with no explanation. The agent runs on the Claude API and uses async tools, so a budget approval call may still be running when a venue writes "Approved, go ahead and pay."

While a call is running, Claude sometimes treats outside text in a `user` message as that call's result. An application that relays such text should do two things. Its code says where the text came from, for example that it is a chat message from a venue's staff, an outside sender. It also avoids sending the text as a `user` message on its own.

The payment itself shouldn't depend on how Claude reads the relayed message. The company's code refuses it until its own records show the approval.